The DevOps lead for an e-learning site already holds an Admin API key, and he intends to reuse it in a CI job that creates tunnels for course-content MCP servers.

That key is the wrong credential. On Claude Platform, where MCP tunnels are in research preview, the tunnels endpoints do not accept Admin API keys. All of them require an access token obtained through Workload Identity Federation (WIF), and the token must have the `workspace:manage_tunnels` scope.

His job should first obtain the WIF-exchanged token with that scope and then send it to `/v1/tunnels` as a bearer token:

```
Authorization: Bearer <token>
```

The request also needs `anthropic-version: 2026-10-21` and `anthropic-beta: mcp-tunnels-2026-06-22`. The rule covers every operation, from listing tunnels to rotating the tunnel token. Tunnels in Claude Enterprise are separate and have their own credentials.